The `try_next()` loop is an optional part of streaming in the Claude API Rust SDK. It exists for programs that handle events one by one. An application that needs only the complete message creates the stream with `accumulate()`, which builds that message, and proceeds directly to `final_message()`.

```rust
let mut stream = client.messages().create_stream(params).accumulate().await?;
let message = stream.final_message().await?;
```